**"Configuration can't be used" banner with no usable models**

Claude Desktop's **Configuration can't be used** or **Your organization's settings can't be used** banner has an account-side cause when its **Details** or **Copy report for IT** text says the provider returned no usable models. The signed-in Claude for Government user has no seat tier, or none of the tier's models is available in Claude for Government. An empty model picker after sign-in means the same. Nothing is wrong with the device's configuration. An organization owner should check the user's seat tier on the Users page and that tier's models on the Seat tiers page.